Noor maintains a popular open-source MCP server and wants contributors' changes published straight from their pull requests. Fork pull requests receive no secrets by default, so she considers switching the trigger to `pull_request_target` and checking out the contributor's code. For publishing to the MCP Registry (in preview), this is something never to do.

The `pull_request_target` trigger runs with her secrets in the base-repository context. If the job checks out the PR-head code, an untrusted fork pull request could exfiltrate the registry token. Restricting the GitHub environment with branch rules does not help, since the ref for that trigger is still the base branch. Only required reviewers on the environment protect against it. The example publishing workflows trigger on version tags:

```yaml
on:
  push:
    tags: ["v*"]
```